After a company rebrand, the Salesforce address that Nadia's team uses has changed, and she needs Claude's existing connection to allow the new one. She searches for the field she filled in at setup and can't find it under the name she remembers.

The host of the Claude Tag Salesforce connector can be edited in place:

1. Go to **Organization settings > Claude Tag > Claude's connectors** and click **Salesforce**.
2. In the **Access from** table, open the menu on the credential's row and click **Edit**.
3. Change the host in the **Edit connection** dialog and click **Save**.

The label is what tripped Nadia up. The setting called **Allowed websites** in the original connect form is labeled **Allowed hosts** in the **Edit connection** dialog.